**We already set a spend limit on our workspace. I figured that's the only ceiling available, so a long-running agent session can just eat into it. True?**

There is a narrower control if you use Claude Managed Agents. A session budget places a hard dollar cap on a Managed Agents session, while the workspace spend limit remains the backstop for your cost controls overall.

Check the units before you set one. The budget amount is expressed in cents, so "500" means $5, and entering "25" gives the session 25 cents, not $25. Anthropic groups session budgets with output caps among the tradeoff levers, the ones that exchange cost for intelligence, rather than among the savings that leave quality untouched.